The W3C `baggage` header holds a set of key-value pairs, and the Claude API uses one of them to identify end users in traces. When a request carries a `user.id` entry with your end user's ID, the API sets `user.id` on that request's API spans. Choose an opaque value such as `4f2a`. To protect user privacy, the API drops any `user.id` containing an email address. For an organization that has a HIPAA or FERPA data-handling restriction with Anthropic, the API doesn't set `user.id` at all.